**`resultType`, `ttlMs`, and `cacheScope` in Python results**

`resultType` is a key that belongs in the result dictionaries of a Python MCP server that receives file uploads from Claude through the low-level `Server` in `mcp` 2.3.0. Its value is `"input_required"` for an upload request and `"complete"` for a refusal. `ttlMs` and `cacheScope` are two more keys, which go in `tools/list` results alongside `resultType`. Uploads use the experimental extension `io.modelcontextprotocol/files`, which is expected to change. A refusal looks like this:

```python
return {
    "resultType": "complete",
    "isError": True,
    "content": [{"type": "text", "text": "This tool doesn't take a file's data in the call."}],
}
```